`SimpleSpanProcessor` is the span processor used in the console tracing setup for the Anthropic PHP SDK. It receives the exporter returned by `(new ConsoleSpanExporterFactory())->create()` and is itself passed to the `TracerProvider` constructor. The resulting tracer provider prints each span to the console. Three imports are involved, all under `OpenTelemetry\SDK\Trace`, and the provider must be registered before the first Claude API call that should be traced.

```php
use OpenTelemetry\SDK\Trace\SpanExporter\ConsoleSpanExporterFactory;
use OpenTelemetry\SDK\Trace\SpanProcessor\SimpleSpanProcessor;
use OpenTelemetry\SDK\Trace\TracerProvider;

$tracerProvider = new TracerProvider(
    new SimpleSpanProcessor((new ConsoleSpanExporterFactory())->create()),
);
```